**Q: Our metal prices bounce around a lot, and I worry about quoting from something stale. How does the quote-build skill in Claude for Manufacturing deal with that?**

A: Anthropic's quote-build skill tells Claude always to state the date of the material price used. Material markets move, and a quote built on a price as of eight months ago is a different number from one built last week, so the reader needs to see how old the basis is. Where the price is volatile, the skill also has Claude say so and add a validity caveat to the quote. The date is stated in every case, while the caveat applies when the price is volatile.